Since the sandboxes run on her own server and are wiped after each job, the developer of a birdwatching log assistant assumes that its conversation history disappears along with them. She is also unsure how finished the saved-notes feature is.

Her assistant uses Claude Managed Agents with memory stores in self-hosted sandboxes. Sessions are stateful resources, and their transcripts persist until she deletes them. Clearing old transcripts is a step she has to take herself.

The feature is not eligible for zero data retention (ZDR). The one exception is self-hosted Managed Agents under Legacy ZDR.

As for maturity, memory stores in self-hosted sandboxes are in beta on the Claude API, and the beta header is `managed-agents-2026-04-01`. Supported models include `claude-sonnet-5` and `claude-opus-4-8`.